The builder form of `fromEnv()` lets an Anthropic Java SDK client load outside configuration and still accept values written in code. It appears in the chain after `AnthropicOkHttpClient.builder()`, where it reads system properties or environment variables. Unlike the static `AnthropicOkHttpClient.fromEnv()`, it does not end the setup, so `.apiKey(...)` can follow before `.build()` returns the `AnthropicClient`.

```java
AnthropicClient client = AnthropicOkHttpClient.builder()
    .fromEnv()
    .apiKey("my-anthropic-api-key")
    .build();
```